**So I've got two weird things on streamed Claude calls: some spans never finish, and others finish with no reply text in them. Same bug, I guess?**

They are unrelated, and each has its own fix.

The Anthropic SDK ends a stream's `anthropic.messages.create` span at one of two moments: when your code has read the stream to the end, or when it closes the stream. A span that stays open means neither happened, so close any stream you abandon partway.

The missing reply concerns content mode, the `traces.content_mode` setting `content`, which records prompts and responses in spans (the default is `metadata_only`). Even in that mode, a streamed response lands on the span only if you read it with `messages.stream()` or your language's equivalent, such as `Messages.NewStreaming()` in Go.